**Q: Same request, same workspace header: it works with my teammate's Claude key and gives me "Workspace not found" with mine. The workspace obviously exists, so what's going on?**

That 404 `not_found_error` means the workspace is outside your key's reach, and a nonexistent workspace is only one way for that to happen. The Claude API also returns ``Workspace `<uuid>` not found.`` when your Developer API key works only in a different workspace. With a key scoped to the organization, it can mean that you, the key's owner, can't access the workspace named in `anthropic-workspace-id`.

Compare your key's scope with your teammate's, then check your own access. The identifier in the message will look unfamiliar because it is the workspace's UUID, not the `wrkspc_` ID that you sent.